Hannah leads a small engineering team and keeps getting the same question from new hires building Claude Code plugins: with several ways to connect, where should they start? She wants a rule short enough for an onboarding note.

The mcp-integration skill in the plugin-dev plugin (anthropics/claude-plugins-official) ends with one: "Focus on stdio for custom/local servers, SSE for hosted services with OAuth."

Both are types of Model Context Protocol (MCP) server. A stdio server runs as a local child process that Claude Code spawns and manages, which suits file system access, local database connections and custom or NPM-packaged servers. An SSE (Server-Sent Events) server is hosted elsewhere and reached by `url`, needs no local installation, and has its OAuth flow handled automatically by Claude Code. The skill also lists HTTP and ws types, but its closing guidance singles out these two.